**Choosing Between the Two Skills in the Checkly Plugin**

The Checkly plugin in the Claude marketplace bundles a pair of skills, `checkly` and `playwright-best-practices-for-agents`. Their descriptions point to different tasks, and the questions below help match a task to a skill.

**Does the task involve a particular kind of monitoring check?** The `checkly` skill says to use it when working with a range of check types. Among those it names are:

- API Checks
- Browser Checks
- URL Monitors
- ICMP Monitors
- Playwright Check Suites
- Heartbeat Monitors

These six are not the complete list, since the description continues past them. Work on any of the six falls within the stated scope of `checkly`.

**Is the task about the quality of a Playwright test?** When the job is to write a test, give it a structure, debug it or stabilize it, the relevant skill is `playwright-best-practices-for-agents`. Its guidance is agent-first and applies to Playwright tests in TypeScript/JavaScript.

**Which command-line tool is in use?** The `checkly` skill operates through the Checkly CLI. The best practices in `playwright-best-practices-for-agents` are organized around `playwright-cli`, which is Playwright's agent CLI.

**What if Playwright appears in both descriptions?** It does. Playwright Check Suites are one of the check types listed for `checkly`, while Playwright tests in TypeScript/JavaScript are the subject of `playwright-best-practices-for-agents`. The wording of each description marks the difference: the first skill concerns monitoring checks, and the second concerns practices for the tests.